Moving to a different cloud is on the roadmap for a survey-analysis service. Its agent, running `claude-opus-5-6`, currently shows researchers brief notes as it reads response files, and the team needs to know whether those notes survive the move.

The notes are thinking progress updates: `thinking` blocks with text, returned when a request sets `thinking={"type": "adaptive", "display": "updates"}` and sends the beta `thinking-display-updates-2026-08-18`. They are offered, with beta status in every case, on the Claude API, Microsoft Foundry, Amazon Bedrock, Claude Platform on AWS, and Claude Models on Google Cloud, both Anthropic managed and Google managed.

One destination has its own way of passing the beta. On Amazon Bedrock's `bedrock-runtime`, the name belongs in the `anthropic_beta` array of the request body:

```json
"anthropic_beta": ["thinking-display-updates-2026-08-18"]
```